**How does the reference Node.js bootstrap handler for Claude Desktop check tokens, and what errors does it send?**

A bootstrap server is the endpoint you host to return each user's configuration. The reference handler verifies Microsoft Entra ID bearer tokens with the `jose` library:

```js
import { createRemoteJWKSet, jwtVerify } from "jose";

const TENANT = process.env.ENTRA_TENANT;
const CLIENT_ID = process.env.CLIENT_ID;
const JWKS = createRemoteJWKSet(
  new URL(`https://login.microsoftonline.com/${TENANT}/discovery/v2.0/keys`),
);
const ENTITLED_ROLES = new Set(["cowork-user", "cowork-power-user"]);

// inside handleBootstrap(req, res)
const token = (req.headers.authorization ?? "").replace(/^Bearer /, "");
let payload;
try {
  ({ payload } = await jwtVerify(token, JWKS, {
    issuer: `https://login.microsoftonline.com/${TENANT}/v2.0`,
    audience: CLIENT_ID,
    algorithms: ["RS256"],
  }));
} catch {
  return res.status(401).json({ error: "invalid_token" });
}
const roles = payload.roles ?? [];
if (!roles.some((r) => ENTITLED_ROLES.has(r))) {
  return res.status(403).json({ error: "not_entitled" });
}
```

Failed verification produces `401` with `invalid_token`. A valid token whose `roles` include neither `cowork-user` nor `cowork-power-user` gets `403` with `not_entitled`, because proving identity does not prove entitlement.